A maintenance manager tracks work in Limble, the shop floor runs its own execution software, and neither is among the connectors that the Claude for Manufacturing plugin works with. He doubts that the vendors will give him API access.

The plugin does not require it. A maintenance system, an MES, or a different ERP or CAD system is named during setup and then runs on scheduled file exports. The plugin's README argues that a plant unable to provide an API can almost always provide a nightly CSV, since it already produces one for somebody's spreadsheet.

Where the vendor publishes an MCP server, there is a second route. Limble does publish one, and the plugin's `custom-connector` skill adds it when the manager chooses. Until then, exports carry the data.